**Q: We attach receipts to our bills in Xero, yet in the pulled data every one of them looks like it has no receipt. What went wrong?**

Check whether the parameter `include_line_items=true` was passed. Xero stores attachments on the bill or invoice itself, and the `has_attachments` field reports on them. According to the Xero reference in the month-end-prep skill (Anthropic's Small Business plugin), that field is returned only when `include_line_items=true` is passed to `get_bills` and `get_invoices`. Leave the parameter off and the field is absent altogether, so every document looks receipt-less. The skill specifies the parameter on both reads when it assembles the month's register.